**Listing what is still running**

Leo, a team lead, wants a short note at the end of each Claude Code turn that names any work still going on behind the scenes. Until now he has scrolled back through the conversation to find out.

A `Stop` hook, which runs when the main Claude Code agent finishes responding, receives a `background_tasks` array. Each entry describes one in-flight task:

- `id`: the task identifier.
- `status`: the current task status.
- `description`: free text capped at 1000 characters, with an in-string `… [+N chars]` marker when clipped.
- `type`: a friendly label such as `shell`, `subagent`, `monitor`, `workflow`, `teammate`, `cloud session` or `MCP task`.

For unrecognized task types, `type` falls back to the raw discriminant, so Leo's script should accept unfamiliar values. The array is present when the task registry is reachable.

```bash
INPUT=$(cat)
echo "$INPUT" | jq -r '.background_tasks[]? | "\(.type) \(.status): \(.description)"' >> tasks.log
```